Testing is the state in which every new Sign in with Claude app begins. Sign in with Claude is the beta Claude Platform feature for logging in to an application with a Claude account. While the app is in testing, only its test users can sign in. Opening it to other people takes two things: the developer publishes the app, and Anthropic reviews it.